**Worked example: reading three setting changes in the Claude Compliance API**

An administrator calls `GET /v1/compliance/activities` and collects three entries from the `updates` arrays of `ClaudeOrganizationSettingsUpdated` activities. In these entries, `type` is an optional string, and `previous_value` and `current_value` are each an optional boolean or null.

```json
[
  {
    "type": "claude_ai_project_sharing_enabled",
    "previous_value": true,
    "current_value": false
  },
  {
    "type": "email_updates_from_anthropic_enabled",
    "previous_value": null,
    "current_value": false
  },
  {
    "type": "claude_science_auto_mode_enabled",
    "previous_value": false,
    "current_value": true
  }
]
```

The first entry, a `ClaudeAIProjectSharingEnabled` object, shows the Claude.ai project sharing setting moving from `true` to `false`. That setting determines whether members can share projects with new recipients, which covers individual people, groups, and the whole organization.

The second entry takes one more step to interpret. It concerns the organization's "Email updates from Anthropic" setting, and its `previous_value` is null. For this setting, a null earlier value means the organization had not set it, so the default applied, and the default is on. The entry is therefore an effective change from on to off, even though no `true` appears in it.

The third entry belongs to the standalone Claude Science desktop app. It shows the setting that lets members use auto mode moving from `false` to `true`. Auto mode is the mode in which Claude approves its own actions and does not ask the member to approve each one.

The administrator's summary reads: project sharing with new recipients turned off, Anthropic email updates turned off from their default, and Claude Science auto mode made available to members.